**Keeping the latest status post from misleading a newcomer**

Someone reading an on-call channel fresh could be misled if the dominant cause of trouble has changed since the last update. The weather routine in Anthropic's anthropics/oncall-kit posts in that situation, as its fictional weather-week log shows on Friday at 09:00. Incident milestones prompt updates too: one on Tuesday, minutes after INC-371 was declared, and one on Thursday reading "INC-371 resolved (still partly_cloudy: checkout p95 backlog draining)". The Friday post carries the trigger name "4h check-in".